Snapchat Ads by Markifact can touch my budgets, but it asks me before changing anything. Correct?

That matches what Markifact states in its Claude marketplace listing for the plugin. Budget management is one of the jobs it gives for its Snapchat Ads MCP, alongside managing audiences and lead forms and pulling reports. On approval the wording is "Every change waits for your approval." A budget adjustment is a change, and so is an edit to an audience or a lead form, so by Markifact's description each of them is held until you approve it.